`event_start` and `event_delta` are the two event delta types in Claude Managed Agents (beta): stream-only previews, never persisted, sent to connections that opt in with `event_deltas`. An `event_start` signals that a previewed event has begun generating and gives the `type` and `id` of that upcoming event. An `event_delta` supplies incremental content and names its previewed event through `event_id`. Their names are the exception to the `{domain}.{action}` convention that persisted event types such as `agent.message` follow.